**We store Claude's compaction block in a database and rebuild `messages` from it. What can go wrong on the way back?**

With on-demand compaction (beta, `compact-2026-09-04`), the `compaction` block is a signed summary, and four kinds of mishandling return a 400:

- **Wrong position:** `compaction_block_misplaced` means summarized messages are still in front of the block.
- **Altered data:** `compaction_signature_invalid` or `compaction_content_mismatch` means its `signature` or `content` changed after the API returned it.
- **Extra fields:** adding something the API didn't return, such as `citations: null`, gives a validation error like `messages.0.content.0.compaction.citations: Extra inputs are not permitted`.
- **Duplicates:** a request with more than one block is rejected.

Make your storage layer return the block exactly as received. Send a single block, the newest, first in `messages`, with the summarized messages removed.